`Anthropic.Helpers` is the Anthropic C# SDK namespace for handler-based refusal fallback, in which a handler on the client lets another model serve a declined request. It is the route for platforms other than the Claude API and Claude Models on Google Cloud (Anthropic managed). The handler is registered on the client, and each conversation gets its own state:

```csharp
using Anthropic.Helpers;

var client = new AnthropicClient { Handlers = [new BetaRefusalFallbackHandler { Fallbacks = [new("claude-opus-4-8")] }] };

var fallbackState = BetaFallbackState.Create();
using (fallbackState.Use())
{
    // requests for this conversation
}
```

A `claude-sonnet-5-5` request that sends `between_tools` cannot use this pattern.